Smart reports delegates in Claude Enterprise can share their reports with other members of the organization and download them, the same way admins can. Several actions are closed to them. They cannot run a report on the whole organization or outside their assigned scope, see reports other people ran unless those are shared with them, rename, archive, or delete reports, or open Manage access to change who can run reports.